Every time a new hire reports that Claude Code "doesn't connect", IT administrator Ruth can't tell whether the company proxy is at fault or the person's setup is. She wants a check that separates the two.

Claude Code's LLM gateway setup includes one: before opening Claude Code, send a one-token request straight to the gateway's `/v1/messages` path, with `curl` in Bash or Zsh or `Invoke-RestMethod` in PowerShell. It confirms that the URL and credential work, so a failure points at the gateway rather than at the Claude Code configuration.

The test commands read shell variables, so new hires need the exports even when the same values are already in a settings file:

```bash
export ANTHROPIC_BASE_URL=https://llm-gateway.example.com
export ANTHROPIC_AUTH_TOKEN=sk-gateway-key
```